Priya, in-house counsel at a furniture maker, has read a design agency's contract one clause at a time. Each IP clause looks acceptable alone, yet she suspects the pieces do not fit together.

The `/ip-clause-review` skill in the ip-legal plugin of Anthropic's claude-for-legal GitHub repository addresses this in Step 4, cross-clause consistency. Its premise is that "IP clauses fail as a system." Claude is told to check five things: whether the license grant matches the scope of what is licensed, whether the warranties cover everything the grant covers, whether the indemnity covers what the warranty promises, whether termination pulls the license back, and whether the IP allocation is consistent with any related SOW, order form or side letter.

Priya can start the review with a file path:

```
/ip-legal:ip-clause-review ~/Documents/vendor-sow.pdf
```

The resulting memo is a draft for attorney review.